Priya maintains a support-ticket agent for a furniture retailer. It runs on Sonnet, and she wants a stronger model to step in on the hard calls, but she has one afternoon and no appetite for rebuilding her code.

Anthropic addressed this case on April 9, 2026, when it introduced the advisor tool in beta on the Claude Platform. The tool implements what Anthropic calls the advisor strategy: Sonnet or Haiku acts as the executor that runs the task, and Opus acts as the advisor that the executor consults. Anthropic's stated aim was to make that strategy a one-line change in an API call.

For Priya, the change means sending the beta header `anthropic-beta: advisor-tool-2026-03-01`, declaring a tool of type `advisor_20260301` in her Messages API request, and adjusting her system prompt for her use case.